**NetSuite and Infor M3 compared in the data-consolidate skill**

The data-consolidate skill in the Claude for Manufacturing plugin can read either of two ERP systems, NetSuite or Infor M3. The shape of the resulting dataset is set by `shared/contracts/consolidated-dataset.md`, which fixes the tabs, columns and required fields. That schema is the plugin's stable interface, and `custom-connector` maps new systems onto it, so it changes deliberately and with a version bump, never incidentally. One of its requirements is an `as_of` timestamp with a time zone on every row.

| | NetSuite | Infor M3 |
|---|---|---|
| Sign of sales order and fulfilment lines | negative | positive |
| Zone for `as_of` | the account's company preference | the server clock (`ARS200MI_ServerTimeZone`) |
| Alternative for the zone | the `## Plant context` source-clock row for NetSuite | the source-clock row for M3 |

Quantity sign is one of the integrity checks that the skill runs in code on every row. The others catch a downtime event that ends before it starts or whose duration disagrees with its own start and end, and a nonconformance report (NCR) whose part or date disagrees with the production work order it cites. A failure becomes a named value in the row's `integrity_flags`, where it is counted and reported. No failure is fixed silently.

When neither zone source is available for a record, the skill tells Claude not to invent a time or a zone. Claude is to mark the row's `as_of` as date-only, flag it, and say which downstream checks are weakened as a result: cross-source correlation in `root-cause-capa` and cross-midnight attribution in `daily-production-report`.